Up to 20 matching elements, with element references, come back when a page is searched by plain-language description in the browser toolset of Anthropic's beta Messages API. The description goes in a string field named `query` and can be as short as "add to cart button" or "search bar". Adding a `tab_id` is optional. The tool that performs this lookup is named `find`, and its input type is `BetaBrowserFindInput`.

```json
{"query": "search bar"}
```